**List Workspace Rate Limits with curl on Claude Platform on AWS**

List Workspace Rate Limits is the beta Claude API endpoint that returns a workspace's rate limits, by default only the groups and limiter types with a workspace-level override. The complete curl request on Claude Platform on AWS is:

```bash
curl https://aws-external-anthropic.$AWS_REGION.api.aws/v1/organizations/workspaces/$WORKSPACE_ID/rate_limits \
    -H 'anthropic-version: 2026-10-21' \
    --aws-sigv4 "aws:amz:$AWS_REGION:aws-external-anthropic" \
    --user "$AWS_ACCESS_KEY_ID:$AWS_SECRET_ACCESS_KEY" \
    -H "x-amz-security-token: $AWS_SESSION_TOKEN" \
    -H "anthropic-workspace-id: $ANTHROPIC_AWS_WORKSPACE_ID"
```

It combines a regional host, the API version header, AWS SigV4 signing, the session token header and the AWS workspace header.